**`ports` accepts more than a Claude Tag allow entry can open**

`ports` in a Claude Tag domain entry takes any number from 1 to 65,535, but that range doesn't describe what Claude can reach. In an environment that Anthropic hosts, an allow entry in a Bundle can't give Claude access to HTTPS on a port other than 443. It can't open a non-HTTP protocol such as SSH there, nor a private network address. The Claude Tag API is in beta and available only to Claude Enterprise organizations.